**Q: Writing a pre-migration checklist before we point our service at Claude Fable 5.2. Our organization has a ZDR arrangement. What must be on the list?**

Two checks belong at the top.

First, read the migration guides for the breaking changes of Claude Fable 5.2 (`claude-fable-5-2`) before you move any existing code to it.

Second, because your organization has a zero data retention (ZDR) arrangement, check the model's data retention requirements before you use it. Do this ahead of the first request.

Both checks apply equally if you later move to Claude Opus 5.6 or Claude Mythos 5.2. Look up the breaking changes and data retention requirements for the specific model you're adopting each time.